**Confirming that Claude Code usage analytics data was deleted**

When every piece of an organization's Claude Code usage data is deleted from its usage analytics, the Claude Compliance API activity feed keeps a record of the event, including a required `actor` field. To find these records, pass the type `claude_code_usage_data_deleted` in the `activity_types[]` query parameter:

```
GET /v1/compliance/activities?activity_types[]=claude_code_usage_data_deleted
```